**Joining a Zoom meeting without a login on Windows**

A bot that joins without signing in supplies a meeting number, a display name, a password and two on/off settings for video and audio. The zoom-meeting-sdk-windows skill, from the Zoom plugin in anthropics/knowledge-work-plugins, shows this for the Zoom Meeting SDK for Windows with a function taking a `UINT64` meeting number and a `std::wstring` password. It marks the user type as `SDK_UT_WITHOUT_LOGIN` and writes `meetingNumber`, `userName`, `psw`, `isVideoOff` and `isAudioOff` into the `withoutloginuserJoin` member, whose type is `JoinParam4WithoutLogin`.

```cpp
bool JoinMeeting(UINT64 meetingNumber, const std::wstring& password) {
    // ...
    JoinParam joinParam;
    joinParam.userType = SDK_UT_WITHOUT_LOGIN;
    JoinParam4WithoutLogin& params = joinParam.param.withoutloginuserJoin;
    params.meetingNumber = meetingNumber;
    params.userName = L"Bot User";
    params.psw = password.c_str();
    params.isVideoOff = false;
    params.isAudioOff = false;
    // ...
}
```